**Q: My `.bat` credential helper for Claude Desktop on 3P sees `"production"` with quote marks, even though the config has none. Is that a bug?**

It's expected. On Windows, Claude Desktop on 3P wraps each argument from `inferenceCredentialHelperArgs` in double quotes when the credential helper, the executable that prints the inference token, is a `.cmd` or `.bat` file. Read the values with `%~1`, `%~2`, and so on to remove the quotes. With the arguments `["--environment", "production"]`, the second value is read like this:

```bat
set ENVIRONMENT=%~2
```

Only `.cmd` and `.bat` helpers need this. A `.ps1` helper, a `.exe` helper, and helpers on macOS and Linux receive each value as written.